**Porting notes: moving a permission setup from Python to Java, PHP, C# or Go**

A permission policy in Claude Managed Agents (beta) controls which tool calls can run. The concepts are the same in every SDK, but the identifiers are spelled differently, so a port from Python needs this mapping:

| API and Python | Java, PHP | C#, Go |
| --- | --- | --- |
| `permission_policy` | `permissionPolicy` | `PermissionPolicy` |
| `default_config` | `defaultConfig` | `DefaultConfig` |
| `evaluated_permission` | `evaluatedPermission` | `EvaluatedPermission` |
| `reason_code` | `reasonCode` | `ReasonCode` |
| `is_error` | `isError` | `IsError` |

C# and Go also capitalize the single-word fields: the `configs` array becomes `Configs`, `evaluation` becomes `Evaluation`, and `name` becomes `Name`.

While translating, find every place where a policy can be set, because a policy left behind changes behavior:

1. **The whole toolset.** `default_config` on `agent_toolset_20260401` or on an `mcp_toolset` entry sets the policy for all of its tools.
2. **One tool.** An entry in `configs` overrides that default for the tool given in `name`. For the agent toolset, the name is one of its available tools, such as `bash`. For an MCP toolset, it is whatever name the MCP server reports for the tool.
3. **A custom tool.** The policy goes in the tool's own definition.

All three places accept `{"type": "auto"}`, the policy under which the server evaluates each call before it runs. Carry that value over explicitly. No toolset defaults to `auto` in the API: the agent toolset and custom tools default to `always_allow`, and MCP toolsets default to `always_ask`. Amazon Bedrock differs, since an agent or MCP toolset sent there with no policy gets `auto`, or `always_ask` where `auto` isn't available.